**Off-limits content in hill-climbing**

Off-limits content is whatever the user declared untouchable before a hill-climbing loop began, the loop being repeated changes to a Claude-powered app measured by a fixed eval. The score does not override that declaration. A change that lifts the score while editing such content, or while breaking any other constraint the user stated, is not an improvement.